An endpoint with no matching method in the beta Anthropic Rust SDK can still be reached from the same client you use for the rest of the Claude API. Build the JSON body, give the endpoint's path, and await the result. Here `/v1/widgets` stands in for a real path:

```rust
let body = json!({ "name": "my-widget" });
let widget: Value = client.post("/v1/widgets").json_body(&body).await?;
```

This works through the client's HTTP methods: `post()` as shown, `get()`, and the others.